Workload Identity Federation is the authentication option that Claude's `ant` CLI recommends for non-interactive workloads, such as CI, servers and containers. The CLI's other options are interactive sign-in, API keys and named profiles. Interactive sign-in, which you start with `ant auth login`, serves a different setting: it is intended for local development and for scripting on your own machine, so a container or CI job should use Workload Identity Federation instead.